**Q: In Python with Zoom RTMS, how do I keep track of which client belongs to which stream, and shut it down when the meeting ends?**

The Python example in the Zoom plugin's RTMS SDK quickstart stores clients in a dict keyed by the payload's `rtms_stream_id`. When a stop event arrives (`meeting.rtms_stopped`, `webinar.rtms_stopped` or `session.rtms_stopped`), it calls `leave()` on the matching client and deletes it:

```python
import rtms

RTMS_EVENTS = ['meeting.rtms_started', 'webinar.rtms_started', 'session.rtms_started']
RTMS_STOP_EVENTS = ['meeting.rtms_stopped', 'webinar.rtms_stopped', 'session.rtms_stopped']

clients = {}

@rtms.onWebhookEvent
def handle_webhook(webhook):
    event = webhook.get('event')
    payload = webhook.get('payload', {})
    stream_id = payload.get('rtms_stream_id')

    if event in RTMS_STOP_EVENTS:
        if stream_id in clients:
            clients[stream_id].leave()
            del clients[stream_id]
        return

    if event not in RTMS_EVENTS:
        return

    client = rtms.Client()
    clients[stream_id] = client
    client.join(payload)
```

One handler covers every product, because `client.join(payload)` transparently accepts both `meeting_uuid` (meetings and webinars) and `session_id` (Video SDK).